**Turning hidden history edits into a list of fixes**

Before migrating from Claude Fable 5, a developer who manages `messages` by hand needs to know which code paths change earlier content. Claude Fable 5.2 can report them without halting the conversation, by dropping affected thinking blocks and continuing. To get that report, call `claude-fable-5-2` for a session with `prefix_mismatch_behavior: "drop_block"` and the beta header `thinking-binding-controls-2026-08-01`, logging `input_transformations` along the way. The entries to hunt down and fix, every one of them, are labeled `prefix_binding_mismatch`.